Priya leads product marketing and has a fourth-quarter release coming. Each time she asks Claude for an announcement email or a sales one-pager, she pastes the same feature list and competitor notes into a new chat.

A project in the Claude app removes that step. A project is a self-contained workspace with its own chats, instructions and knowledge base, which is the set of uploaded documents Claude references. For a Q4 product launch, Priya clicks "Projects" in the left sidebar, then "+ New Project", and names it. On the right side of the project page, under "Context" or "Files", she clicks "Add" or "+" and uploads the product specs, the competitive analysis and her messaging brainstorming notes. Every chat she starts in that project then has this material available, whether she is asking a question or drafting a document.